Having HIPAA readiness enabled rules an organization out of one beta feature of the Claude API: webhook endpoints owned at the organization level instead of by a workspace. These are called organization webhook endpoints, and `GET /v1/organizations/webhooks` is the call that lists them. An organization without HIPAA readiness enabled still has two conditions to meet, namely that Anthropic has turned the feature on for it and that each request includes `anthropic-beta: webhooks-2026-10-07`.